A freelancer who has just taken over paid advertising for a bicycle retailer is unsure how often to check on things. She does not want to miss a rejected ad or let the same creative run too long. The performance-report skill in Anthropic's Marketing plugin gives a continuous optimization cadence, a recurring schedule of checks, whose shorter intervals answer her question:

- **Daily**: monitor paid campaigns for budget pacing, anomalies and disapproved ads.
- **Weekly**: review channel performance, pause underperformers and scale winners.
- **Bi-weekly**: refresh ad creative and test new variants.

Under this schedule a disapproved ad is caught in the daily check, decisions to pause or scale are made in the weekly review, and new creative arrives on the bi-weekly rhythm.